One day is the default lifetime, and 7 days the alternative under **Expires in**, for the credential whose holder can add a certificate authority (CA) to a Claude Enterprise MCP tunnel or revoke one. That credential is the setup token. Engineers who bring their own CA or their own server certificate don't need it. For other deployments, an Owner clicks **Setup tokens > Create setup token** in claude.ai and copies the value right away, since it is displayed only once.